**`AgentCustomToolUse` with permission `Ask` (Managed Agents, Rust)**

An `AgentCustomToolUse` event with `evaluated_permission` of `Ask` is a call to one of your own tools that needs a decision first. In Claude Managed Agents (beta), the Rust client sends a `user_tool_confirmation` and, if it allowed the call, stores it by ID without running it. Execution waits for the server's `UserToolConfirmation` echo with the same `tool_use_id` and a `result` of `Allow`. Here `approve` decides, `confirm` sends the confirmation, and `run` executes the tool and sends its result.

```rust
use anthropic::types::beta::sessions::events::{
    BetaManagedAgentsAgentEvaluatedPermission as Permission,
    BetaManagedAgentsStreamSessionEvents as Event,
    BetaManagedAgentsUserToolConfirmationResult as Decision,
};

let mut approved = std::collections::HashMap::new(); // before the loop

match event { // inside the loop
    Event::AgentCustomToolUse(call) if call.evaluated_permission == Some(Permission::Ask) => {
        let allowed = approve(&call.name, &call.input);
        confirm(&call.id, allowed).await?;
        if allowed {
            approved.insert(call.id.clone(), call);
        }
    }
    Event::UserToolConfirmation(echo) => {
        if let (Some(call), Decision::Allow) = (approved.remove(&echo.tool_use_id), echo.result) {
            run(&call.id, &call.name, &call.input).await?;
        }
    }
    _ => {}
}
```